**Upgrade first, then tighten the permission policy**

Order matters when you add approvals to a Claude Managed Agents tool that an SDK component executes for you. Change the `permission_policy` to `always_ask` or `auto` while still on an older SDK, and the session tool runner or environment worker can execute all calls, denied ones among them. Install the latest SDK beforehand. It waits on each `ask` until your code has sent the `user.tool_confirmation`, and it is also the release that has types for the new fields.